Still supported, but now labeled legacy: that was the status Anthropic gave its older usage and cost reporting interfaces on October 29, 2026, the day the Usage and Cost Analytics API launched in beta. Two groups were affected. One was the Usage and Cost API. The other was a set of Claude Enterprise Analytics API endpoints, namely `cost_report`, `usage_report`, `user_cost_report`, and `user_usage_report`. Anthropic pointed owners of existing integrations to a separate migration guide for each group.